**Q: Right now my backend attaches a user's access token to every request it makes to the agent. It feels clumsy. Does Claude Managed Agents have something better?**

Yes: vaults and credentials, a beta feature behind the header `managed-agents-2026-04-01`. You register a credential for a third-party service once, inside a vault that belongs to one end user. From then on you reference it by ID when you create a session. Three chores disappear as a result. Tokens no longer travel with each call, you have no secret store of your own to operate, and you keep track of which end user the agent was acting for, since the session points at that user's vault.